Server-side fallbacks became part of ClaudeForFoundationModels (anthropics/ClaudeForFoundationModels) on 2026-09-09. A developer on version 0.1.4 of 2026-07-24 who wants them is looking for the release that followed, version 0.2.0. That upgrade comes with a warning: 0.2.0 included a breaking change, under which the project moved to Xcode 27 beta 5 and replayed assistant turns, the model's earlier replies, as the API sent them.